Besides being a request parameter, `context_management` is also a field in the Messages API response when a request uses context editing (beta header `context-management-2025-06-27`), the Claude API feature that clears old content from the prompt on the server. The response field contains an `applied_edits` array showing which edits were applied, with statistics about the content and input tokens cleared.

```json
{
  "context_management": {
    "applied_edits": [
      {
        "type": "clear_tool_uses_20250919",
        "cleared_tool_uses": 8,
        "cleared_input_tokens": 50000
      }
    ]
  }
}
```